**New `claude agents` flags in Claude Code 2.1.142**

`claude agents`, the command for agent view (a Research Preview when it launched in 2.1.139), received eight flags in Claude Code 2.1.142 on May 14, 2026:

```
--add-dir
--settings
--mcp-config
--plugin-dir
--permission-mode
--model
--effort
--dangerously-skip-permissions
```

Their purpose was to configure the background sessions that get dispatched from it.